**Three of our Claude Managed Agents environments differ: one `limited`, one `unrestricted`, one self-hosted. In which of them will the agent's web lookups be filtered by the environment?**

Only in the `limited` one. The `web_search` and `web_fetch` tools execute on Anthropic's servers, not in the session's container, but `limited` networking still applies its `allowed_hosts` list to them. A fetch for a host outside that list returns an error result to the agent, and search results from such hosts are omitted.

The `unrestricted` environment places no limit on the two tools, and neither does the self-hosted one, where tool execution happens in your own infrastructure. To narrow web access for agents in those two environments, use the tools' own settings: `allowed_domains`, `blocked_domains` or `enabled: false`.